**Q: After swapping credentials, `terraform plan` on the Claude API halts over a workspace mismatch. I never touched `workspace_id`. What happened?**

Your new credential most likely belongs to a different workspace. In the Anthropic Terraform provider (beta), the credential chooses the workspace on the Claude API. The `workspace_id` argument is optional and doesn't select anything, and the provider stops when it differs from the credential's workspace. Use a credential for the workspace you want, or correct or remove `workspace_id`.

One exception exists from provider version 0.2.0. An API key that isn't scoped to a workspace acts in the workspace that `workspace_id` names. That exception doesn't cover Admin API keys, and it doesn't apply to earlier provider versions.